`built_in` and `custom` are the two nested attributes under `source` in the `anthropic_rbac_roles` data source of the Anthropic Terraform provider. According to the provider's documentation, a `built_in` RBAC (role-based access control) Role is provisioned by Anthropic, and the organization's administrators cannot change or delete it. A `custom` role is one that those administrators can change and delete.